Out of the box, the self-hosted Agent Proxy for Claude Code takes the secrets and tokens that Anthropic sends it from credentials saved in an organization's settings. An operator who wants the proxy to refuse those values can turn that behavior off, keeping in mind that anything saved in the organization's settings continues to be stored by Anthropic. The switch is an environment variable set in the proxy's environment: give `SELF_HOSTED_AGENT_PROXY_ACCEPT_INLINE_SECRETS` the value `false`.